# Message template: asking a gateway owner about `web_search` and `web_fetch`

An operator of a self-hosted Claude Managed Agents server has two things to verify before enabling web tools. The first is that the inference provider supports the web tools that the agents need. The second applies only when a model gateway sits between the server and the provider, and it needs an answer from whoever owns that gateway. The following message can be adapted for that request.

> Subject: Confirm forwarding of two tool definitions
>
> We run a self-hosted Claude Managed Agents server behind your gateway. Its `web_search` and `web_fetch` tools, which let agents search the web and read pages through the inference provider, are still off, as they are by default. We plan to enable them by adding this block to our settings file and applying the change:
>
> ```yaml
> web_tools:
>   enabled: true
> ```
>
> Please confirm two points. Does the gateway pass both tool definitions along unchanged? Does it send them to a provider that runs them?
>
> We are asking first because the failure is broad. Should the gateway reject the definitions after we enable the tools, every turn fails for agents that use the default toolset.
>
> Also note that once the tools are on, search queries and fetched URLs can carry session text to the provider's search service and to the sites that our agents read.

The settings change should wait until the owner has confirmed both points.